On Monday morning, three analysts at a market research company report that they signed in to Claude through Okta and are no longer in the company's organization. Last week their administrator, Luis, turned on **Enable group mappings**, which ties Okta groups to Claude roles or seat types. The company uses JIT provisioning, where people are provisioned on their first single sign-on login.

Under JIT with group mappings, Claude removes a user from the organization at their next login when the sign-in includes no mapped group. That happens when the Okta SAML app lacks a Group Attribute Statement named "groups," because sign-ins then arrive with no group information.

Luis opens the SAML settings of the Claude app in Okta and adds the "groups" statement, with a filter covering every Okta group he maps to a role or seat type.